Ninety days is the proposed window for calling an opportunity "sourced" by Common Room: the first sourced action must precede the opportunity's creation and fall within that span. Sourced actions are `recordsAddedToSep` to sequence destinations and/or `tasksMarkedDone`. "Influenced" needs any action before close, and its listed actions are `contactsResearched` and `recordsActioned`. An action is tied to an Account when its company domain, or else the contact email domain, equals the Account domain. These are starting values in the definition that the Common Room plugin's roi-attribution skill asks the user to confirm or edit.